A subagent in Claude Code is a scoped helper that runs inside a single session. It has a context window of its own and its own tool limits, meaning a defined set of tools it may touch. Subagents suit jobs that recur in multiple tasks. Verifying that the app runs as expected is one such job.